**Which Claude Code release addressed memory in long or heavy sessions**

Long runs of `claude -p` or the Agent SDK, conversations after compaction, and sessions connected to a large number of MCP servers were all named in one memory improvement for Claude Code. The same change covered resumed terminal sessions, sessions running with Remote Control on, and `/usage`. It shipped on December 3, 2026, in Claude Code version 2.1.336.